The `browser-use-demo` in Anthropic's claude-quickstarts repository can serve as a template for another browser automation project with Claude. A developer first copies `browser.py`, the main tool, together with the `browser_tool_utils/` folder of JavaScript utilities. Next, `loop.py`, the sampling loop, is adapted for the project's own API integration. The last step is to build a UI or to use `streamlit.py` as a starting point.